**I only typed `claude`, no flags at all. Why is the error complaining about `--print`?**

Claude Code's interactive UI starts only when stdout is a terminal. If stdout is redirected, or the console isn't a real terminal, as with PowerShell ISE and some IDE output panes, bare `claude` runs non-interactively. That's the same mode as `claude -p` (`--print`), and it requires a prompt. With none supplied, you get this message even though you never passed the flag:

```text
Error: Input must be provided either through stdin or as a prompt argument when using --print
```

Run `claude` in a real terminal if you want the interactive UI, or supply a prompt for a one-shot reply with `claude -p "your question"`.